A children's librarian wonders whether a laptop camera and a microphone could put on a show that reacts to the kids sitting in front of it. Virtual Puppet Theater does this in a browser. Full stack developer Rene Hangstrup Møller built it because Claude Opus 4.7's spatial reasoning capabilities intrigued him, and it won the Most Creative Use of Opus 4.7 prize at Anthropic's Built with Opus 4.7 Claude Code hackathon. The app turns webcam video and voice into an interactive puppet show. One animated puppet mirrors the user's movements in real time. A second, AI-driven companion puppet banters with the user. Spoken prompts can transform the scenery and spawn 3D props on the fly, so a child who describes a scene aloud can change the stage.